# Stored content versus uploaded content

When a member of a Claude Enterprise organization attaches a file to a claude.ai chat, two versions of it can exist: the file on the member's computer and the content that claude.ai kept. The Compliance API knows only the second. Its Download file content endpoint streams whatever claude.ai stored, and that is not always identical to the upload.

**Images.** A picture can be served as a processed copy, so its bytes may differ from the ones the member sent.

**Documents.** Some documents attached to chats, for example Word files, PowerPoint files and some PDFs, are stored as the text that claude.ai extracted from them. The download keeps the original file name but holds the extracted text, and the Compliance API offers no way to get the original document.

The descriptive values around a download fall into two groups. The first group tracks the stored content: `size_bytes` and `md5` measure it, and the `Content-MD5` response header is the MD5 digest of the bytes actually served, base64-encoded according to RFC 1864. A download should be checked against these values. A comparison with a hash of the member's own copy can fail even though the transfer was correct.

The second group can still describe the upload. The file name and `mime_type` may name the format that the member sent. So may the `Content-Type` header, which reports the MIME type recorded for the stored content and, for extracted text, can still be the original document's type. A program that needs the real format has to inspect the returned bytes.

One header says nothing about the content at all: `Transfer-Encoding: chunked` is set on every file content response.